**My exporter processes local sessions one by one and is stuck on a single ID. The Compliance API keeps saying it can't evaluate retention overrides "for this session". What should the loop do?**

Move past it. When the retrieve or messages endpoint returns this 503 `overloaded_error`, a retention or data-handling setting for that session could not be evaluated yet, and the condition can persist for an extended period. Have the loop record the session ID, skip it, and carry on with the remaining sessions.

Try the skipped ID again on a later run. At that point, start its messages walk with no `page` parameter, since messages page cursors expire 24 hours after the walk's first page. If the same session fails across runs, contact your Anthropic representative and supply the `request-id` response header.